A print shop's backend already has a function that sends jobs to the label printer. Jin wants the agent to trigger it, and his workaround is to scan Claude's replies for a magic phrase such as "PRINT NOW" and parse the words after it.

A custom tool in Claude Managed Agents (beta, header `managed-agents-2026-04-01`) replaces that parsing. It is an entry with `type: "custom"` in the `tools` array of `POST /v1/agents`, and the API client runs it rather than the agent:

```json
{
  "type": "custom",
  "name": "print_label",
  "description": "Send a shipping label to the shop's printer.",
  "input_schema": {
    "type": "object",
    "properties": {"order_id": {"type": "string"}},
    "required": ["order_id"]
  }
}
```

Calls reach Jin's application as `agent.custom_tool_use` events, and each event says what the client does next. His code should read the event's `evaluated_permission` before printing. On allow it runs the function and sends `user.custom_tool_result`, on ask it answers with `user.tool_confirmation` first, and on deny it does not run the tool.